**I've led engineering teams for years, and I'm curious where the bottleneck goes once generating code is cheap. What did Deepgram run into?**

Validation became the constraint. Anthropic's case study on Deepgram reported that cheap code generation moved the limit from producing code to checking it, so the speech-model company wrote more tests, not fewer. Its engineering work shifted from writing code to defining behavior and reviewing results. An internal cohort analysis pointed the same way: regular and power Claude users produced durable code, meaning code that stayed in the codebase, at roughly 4–10x the rate of non-users, but the heaviest use drove about 9x higher churn. Deepgram responded by setting higher test-coverage standards for Claude-generated code.